**Approving the connector again changes nothing**

Marco, a product manager, uses a tool he linked to his claude.ai account from inside Claude Code. It stopped responding, and he has approved the tool's access twice more with no effect.

The tool is a claude.ai connector, and the `/mcp` panel in Claude Code shows it as `session token rejected`. Its detail view reads:

```text
claude.ai rejected the session token. Run /login, then reconnect.
```

Two separate credentials are involved. One is the connector's own authorization in claude.ai, which Marco keeps renewing. The other is the token from his Claude Code login, and that is the one claude.ai rejected. Because the login is what failed, authorizing the connector again doesn't resolve the error. Marco needs to run `/login` to sign in again and then reconnect the connector from `/mcp`.